**Writing a runbook for our Claude Enterprise MCP tunnel. I put "revoke the old CA" at the top of the section about adopting a CA that setup added. Correct?**

Move it to the bottom. The old certificate authority (CA) is revoked last, after three gates pass in this sequence:

1. `openssl verify` prints `OK`, showing that the stored CA signed the stored server certificate.
2. An Owner confirms that the CA fingerprint printed from the install matches the CA that setup added.
3. A tool call test through the tunnel passes.

If gate 1 or gate 2 fails, revoke nothing. Revoking a CA makes requests fail immediately on any install still using it. Research preview tunnels need release 3.0.0 or later for these steps.